**Getting skills from the same server that supplies tools**

A Claude Code user can receive skills from an MCP server together with that server's tools, whether the server is a claude.ai connector, one the user added, or one a plugin brought. Version matters here: v2.1.331 is the earliest Claude Code release that supports these skills, and a connector's skills need v2.1.347 or newer. In the Desktop app, the version to check is the Code tab's Claude Code version. This capability is called Skills over MCP.